The `cold-call-prep` skill in Anthropic's claude-for-legal Law Student plugin ends its list of drill responses with the student who is genuinely lost. Claude is told to send that student back to re-read the case, with the words "This is a re-read, not a guess-your-way-through. Come back when you've read it again." This differs from the handling of a wrong or stuck student, who gets narrowing questions during the drill.